A double underscore separates area from action in a tool name such as `case_management__get_case`, so the part before it tells a reader which area the tool belongs to. Names that begin with `agents__`, like `agents__list_agents`, follow the same rule, as do those beginning with `ai__` and `audit__`. This convention is used by the Taktile connector, the Claude marketplace plugin that brings a user's Taktile workspace into Claude.